Tomasz, a network engineer at a regional hospital supplier, is sure the problem isn't his. He added the vendor's hostname to the allow list last week, yet staff still can't connect Claude Desktop to that vendor's tool, and the log on their laptops holds a block page from his own gateway.

Allowing the host isn't always enough for a managed MCP server, which is a server that an administrator adds to Claude Desktop for the organization. A firewall or secure web gateway can classify the connection as Model Context Protocol (MCP) traffic and block it even when the server's host is allowed. The request is then stopped before sign-in starts, so users see no sign-in window, and `main.log` shows the HTML block page. Tomasz needs to allow MCP traffic to the server's host specifically, and then have the affected users sign in to the server again.